A help-desk lead at an engineering firm gets tickets from new hires whose AWS connection settings haven't taken effect. The settings come from the company's configuration server, and nobody has approved them.

Claude Desktop on 3P marks `inferenceBedrockBaseUrl`, `inferenceBedrockSsoStartUrl`, `inferenceBedrockSsoRegion` and `inferenceBedrockSsoAccountId` as consent-required. When a bootstrap server (a server that delivers configuration to the app) supplies one of these values, it applies only after the user approves it. The exception is when machine-scoped device management set that server's address. The `trustBootstrapDelivery` key overrides this default.

For the current tickets, the lead can ask each user to approve the values. To remove the step, an administrator can set the server's address through machine-scoped device management, or place the values in an MDM profile, the local configuration file or the Enterprise Admin Console, where no approval is needed.